**Course walkthrough: the four parts of "AI Fluency for pK–12 educators"**

The Claude Academy course "AI Fluency for pK–12 educators" runs about 3 hours and contains 1 quiz. Its lessons fall into four parts.

1. **Introduction and AI Fluency framework (3 lessons).** The opening part defines AI Fluency and introduces the 4D Framework, whose four competencies are Delegation, Description, Discernment and Diligence.

2. **How AI works (1 lesson).** Here learners build a working mental model of what today's AI can and can't do reliably. The hands-on element is an interactive next-token simulator, which learners explore in order to see why those limits matter when AI is put to work in teaching practice. This connects to one of the course's stated outcomes: recognizing the capabilities and limitations of generative AI, including hallucinations and knowledge cutoffs.

3. **Using AI responsibly (3 lessons).** These lessons deal with creating high-quality outputs and working ethically with AI, using the kinds of tasks educators face every day.

4. **Putting it all together (1 lesson).** The closing lesson unites all four dimensions of the framework. Learners choose a real task from their own work and run a complete end-to-end 4D workflow on it. They then plan their next steps and earn the completion badge.

Along the way, learners also draft personal ethical commitments and an AI value document, both grounded in their own values.